The Clinical Trial Forecast README has users make a Claude Science project and paste this text into its custom instructions, which govern Claude in that project:

```
This project runs the clinical-trial-forecast skill.
If your first message begins "HOW THIS STEP IS RUN HERE", you are a helper (a sub-agent): do what that message says and skip the rest of this note.
- Every helper the skill's workflow script hands you is done by a sub-agent, never by you. Treat the loop in SKILL.md part B, step 6, as the task itself.
- Sub-agents reach files by absolute path only.
- Stop only processes you started, by their PID. Never use pkill -f or killall.
- Do not ask me questions. Go straight through the skill's phases.
```

A PID is a process ID. The second line lets an agent recognize itself as a helper.